Order-book depth, funding, open interest, liquidations and live positions describe the state of a Hyperliquid market, while a full trading history with profit and loss (PnL) describes what traders have done. A Claude user can reach both kinds of data, plus HIP-4 prediction and outcome markets, through Coinversa Pulse, a plugin whose Claude marketplace listing includes all of them in its coverage.